The `lifecycle` block of a Claude Tag channel or workspace resource is where you tell Terraform to keep changes made in claude.ai or Slack. List the setting in `ignore_changes`:

```hcl
lifecycle {
  ignore_changes = [settings.instructions]
}
```

Later applies then keep outside edits to `instructions`. The first apply is an exception: `ignore_changes` has no effect on it, so a setting you leave out still gets cleared. This applies to the Anthropic provider and the Claude Tag API, in beta for Claude Enterprise organizations only.